A spreadsheet called "who gets what" tracks Claude's Slack access at a wind farm operator. It has four recurring chores: six site channels need identical tools, new crews should get theirs from the provisioning pipeline, a finished project's channel must lose its access, and the guidance for the turbine tools changes each season.

All four chores match Claude Tag Bundles. A Bundle is a named set of access, such as repositories and credentials, with optional instructions for Claude. Bundles are the right choice for:

- Giving Claude the same access in several channels or across a workspace
- Granting teams their tools from a pipeline
- Taking back access given to a channel or workspace
- Updating the instructions for a set of tools

The operator attaches, detaches and updates Bundles with the Claude Tag API, a beta open to Claude Enterprise organizations only.